**Annotated snippet: from a single `pause_turn` check to a loop (Claude Python SDK)**

The Claude API runs web search, a server tool, in a server-side loop that may pause on a long turn with the `pause_turn` stop reason. The basic recipe tests `response.stop_reason == "pause_turn"`, places `{"role": "assistant", "content": response.content}` after the original user message, and calls the API again. One check is not enough, because the continued turn can pause too.

```python
client = anthropic.Anthropic()
tools = [{"type": "web_search_20250305", "name": "web_search", "max_uses": 10}]  # (1)
messages = [{"role": "user", "content": "Survey recent battery recycling research"}]

response = client.messages.create(
    model="claude-opus-5-6", max_tokens=4096, messages=messages, tools=tools
)

continuations = 0
while response.stop_reason == "pause_turn" and continuations < 5:  # (2)
    messages.append({"role": "assistant", "content": response.content})  # (3)
    response = client.messages.create(
        model="claude-opus-5-6", max_tokens=4096, messages=messages, tools=tools
    )
    continuations += 1
```

1. One `tools` variable serves every request. A paused turn can end with a `server_tool_use` block that has not run, and omitting its tool produces a validation error. Turns that mix server and client tools follow the same rule: resuming without the waiting tool returns a 400 that ends like ``but no `web_fetch` tool was provided``.
2. Any other stop reason ends the loop. The cap of 5 is this application's choice, set like any retry limit.
3. Appending preserves every paused response in order. Each continuation carries new content only, so leaving out an earlier one loses that work and can return a 400 error.

This code does not enable Resumable Messages, a beta feature. A request that enables it continues a `pause_turn` response with the response's resumption token, and a continuation that enables the feature without a token can return a 400 error.